A property-management app's maintenance assistant has stopped returning work orders. Its data comes from an MCP server inside the company's cluster, reached through an MCP tunnel on Claude Platform (a research preview that requires requesting access) installed with the Anthropic Helm chart. The developer keeps restarting pods at random and learns nothing.

Anthropic's troubleshooting guidance for MCP tunnels diagnoses three kinds of issue: connectivity, TLS and routing. Reading the two containers' logs comes first:

```bash
kubectl -n mcp-tunnel logs deploy/mcp-tunnel -c mcp-proxy
kubectl -n mcp-tunnel logs deploy/mcp-tunnel -c cloudflared
```

The developer then has concrete things to compare. The cluster needs outbound access to `api.anthropic.com` (443 TCP) and the tunnel edge (7844 TCP and UDP). Monitoring certificate expiry remains the operator's responsibility. The route in the URL must be a key from `gateway.config.routes`. The guidance is at https://platform.claude.com/docs/en/agents-and-tools/mcp-tunnels/troubleshooting.